A crop-advice chatbot for farmers logs every Claude API call, and its developer fills the log's workspace column with the made-up label "main" whenever traffic goes through the space that came with the organization. He assumes that this space has no real identifier.

It does have one. Workspace IDs on Claude Platform begin with the prefix `wrkspc_`, as in this example:

```
wrkspc_01JwQvzr7rXLA5AGx3HKfFUJ
```

The default workspace, the one that every organization has, carries an ID of the same form as any other workspace. Two places reveal it. API responses carry it in the `anthropic-workspace-id` response header, so the logger can copy the value from there. A Developer API key scoped to the default workspace also holds the ID in the key's `scope` field. Either value can replace the hard-coded label.